**The `Authorization` header in a Delete project document request**

In Anthropic's example call to Delete project document, a Claude Compliance API endpoint that permanently hard-deletes a project document, the `Authorization` header carries the credential. Its value is the word `Bearer` followed by a compliance API key, read from the shell variable `$ANTHROPIC_COMPLIANCE_API_KEY`. The same request sets `anthropic-version` to `2026-10-21`. The two curl header flags are:

```bash
-H 'anthropic-version: 2026-10-21' \
-H "Authorization: Bearer $ANTHROPIC_COMPLIANCE_API_KEY"
```